An audiovisual technician at a hospital's training center is building a small admin panel. She wants to see how one particular room is configured, change that configuration, and operate the room remotely.

The Zoom Rooms API separates configuration from control. According to the Rooms endpoint inventory in the Zoom plugin for Claude (`anthropics/knowledge-work-plugins`), a single room's settings live at `/rooms/{id}/settings`, while room controls go through `/rooms/{id}/events`:

```
GET   /rooms/{id}/settings   getZRSettings
PATCH /rooms/{id}/settings   updateZRSettings
PATCH /rooms/{id}/events     ZoomRoomsControls
```

Her panel loads the current settings with `getZRSettings` and saves changes with `updateZRSettings`. Its control buttons call `ZoomRoomsControls`, summarized as "Use Zoom Room controls". These three paths name the placeholder `{id}`, while paths such as `/rooms/{roomId}` use `{roomId}`. All are relative to `https://api.zoom.us/v2`, and the scopes for each operation should be checked on the Zoom API Hub.